**When one question takes several tool calls**

Some user questions cannot be answered with a single tool call. To answer "What day is 103 days from today?", Claude must first get the current date and only then add 103 days to it. An application on the Claude API that gives Claude several tools should expect chains like this and process them automatically, running each requested tool and returning its result until the final answer arrives. This back-and-forth of sequential tool requests is known as the multi-turn tool pattern.